**Why did Shopify pick Claude? Did it look at other vendors first?**

It did. Anthropic's "The Enterprise AI Transformation Guide for Retail" says that Shopify, the global e-commerce platform powering millions of merchants, evaluated multiple AI providers before selecting Claude. The guide gives two reasons for the choice. One was Claude's reasoning capabilities. The other was the balance between latency (how long a response takes to arrive) and quality, which the guide calls critical for real-time merchant interactions. Those interactions take place in Sidekick, the Claude-powered AI assistant through which Shopify gives merchants conversational commerce guidance.